**Q: My Code tab in Claude Desktop has the prompt box in the center of the window, and I can't find "New environment" anywhere. Where did it go?**

With a centered prompt box, open the folder menu, which is the first control under the box, and look in its **Environments** submenu. That submenu lists your saved environments (entries that record where Claude runs) and has the **New environment** option.

If you haven't started a session yet, start one in any folder first so the submenu appears.

Creating a local or SSH environment can take one extra step. If the folder menu shows **Open a folder**, select it and choose your project folder. Then open the folder menu again and select **New environment** from the **Environments** submenu.